`claude-code-agentcore-role` is the IAM role used by the AgentCore container in Anthropic's archived riv2025-long-horizon-coding-agent-demo. It is one piece of an authentication setup in which the harness, the system that runs the agent, relies on AWS IAM throughout. GitHub Actions authenticates through OIDC with a dedicated IAM role that is configured in the CDK stack. The generated Canopy app is different: it uses API Gateway without auth because it is a demo app.